When an eval of a Claude-powered app suddenly reports an implausibly good score, the working assumption is that the measurement is broken, not that the app made a breakthrough. That assumption holds until someone verifies the figure by hand. Relying on a lucky catch is not enough, so the improvement loop schedules the verification as a regular part of the procedure: a manual cross-check of the number.